List projects has the widest coverage of the three bulk sources of claude.ai project IDs for the beta project tag endpoints. This Compliance API operation lists every project, including deleted classic projects and projects nobody has used, and gives each ID in `id`. It requires the Compliance API to be turned on and the `read:compliance_user_data` scope. Because a key with that scope can read every chat, file, and project in the organization, keep the scope on a separate key from the one that sets project tags.